The advisor tool (beta, tool type `advisor_20260301`) in the Claude Messages API involves two `model` fields. The top-level one selects the executor, the model that carries out the task. The one inside the tool definition selects the advisor, the model consulted mid-generation for strategic guidance. These two models have to make a valid pair; otherwise the API responds with a `400 invalid_request_error` naming the pair.

```python
# Python: the model inside the tool definition is the advisor
tools = [
    {
        "type": "advisor_20260301",
        "name": "advisor",
        "model": "claude-opus-5-6",
    }
]
```